A new hire follows a teammate's setup notes, launches the server, and sees it stop because it does not know which agent to use. The project is the Linear × Claude Managed Agents bridge from anthropics/claude-quickstarts, which connects Linear issues to a Claude agent. The message is:

```
FATAL: no agent or environment ID
```

The bridge reads both IDs from `claude-lock.json`, a lockfile written by `ant apply agents environments` and expected beside `package.json`. There are three ways to end up without them. The command has not run in this directory yet. It ran from another directory, so the lockfile is there instead. Or it stopped partway, and the lockfile lacks one of the two IDs.

In each case he runs the command again from the bridge's own directory and reads any error that it prints:

```bash
ant apply agents environments
```